"Batch action" is the Claude API term for a turn in which Claude returns several member tool calls of the computer use tool or the browser use tool. Three rules govern it. The calls run sequentially, in their order of appearance. Execution halts at the first failure. Each skipped call is answered with the exact text that the tool in question defines. These rules are stricter than those for general parallel tool use, where the developer chooses the order.